**Timeline: Phase 1 of the asset-comps skill, from trigger to handoff**

The asset-comps skill, in Anthropic's anthropics/life-sciences GitHub repository, maps the competitors of a drug asset, which it calls the subject asset. Its first phase, Enumeration, follows this order.

1. **Trigger.** Enumeration runs when `progress.json` doesn't exist or when `current_phase == "enumeration"`. The aim is to find all potential competitors, and the skill prefers a list that includes too many over one that misses a key competitor.

2. **Subject profile.** Claude is told to begin by profiling the subject asset from sources and not from memory: company, target, mechanism, stage in the indication and region, key clinical data and any stated development timeline. Tiering and every later comparison rest on this profile. When the asset can't be identified, the instruction is to stop and ask the user. On an unattended run, Claude is to say why in `iteration_notes` in `progress.json` and end the run.

3. **Search.** Searching continues until saturation, within the budget in SKILL.md. The phase is done when additional searches stop yielding new competitors, or when enumeration has used its share of the budget. In the second case, the search strategies that were not tried are noted in `anomaly_flags`.

4. **Write-out.** Claude creates the `<workdir>/waypoints` directory and writes every competitor to `waypoints/enumeration.json`, following the schema in `waypoint-schemas.md`.

5. **Checkpoint.** The skill requires a checkpoint with the user before Phase 2 begins.

6. **Handoff.** Only once the user continues is `waypoints/progress.json` updated with `current_phase="research"`.